Everything under `/docs/` but not the bare `/docs` path: that is what `^/docs/` selects in a Claude Tag allow or block rule. Drop the caret and the trailing slash, and `/docs` picks up `/docs-old` and `/private/docs/plan` as well, since matching can begin at any position. The text being tested is the request's path after decoding, with its query string excluded. These expressions use RE2 syntax and are called path patterns, listed in a domain entry's `match.path_patterns` field in the beta Claude Tag API for Claude Enterprise organizations.